Meko stores agent traces, records of what an agent thought or did, and keeps them in a visual portal. According to its listing in the Claude marketplace, this lets users see the agent's thinking and actions during conversations or during agentic work. Meko describes itself as a data-persistence cloud platform for teams of AI agents and humans.